Five times the nominal input limit can flow through the Claude API when four out of every five input tokens are read from cache. Under a 2,000,000 ITPM (input tokens per minute) limit, that 80 percent hit rate means 10,000,000 total tokens a minute, of which 2M are uncached and 8M are cached. The 8M are exempt from the limit but not from billing, since they are charged at the cache read rate, a fraction of the base input price. The feature behind this gain is prompt caching.